Before Monday's board meeting, a sports club treasurer has one CSV of membership income and needs projections, a short written summary and slides. He usually builds each in a different program and retypes the numbers.

Claude's code execution and file creation feature converts documents from one format to another while preserving or enhancing the content, and it can chain several conversions. He uploads the CSV and prompts Claude to create a financial model, write a memo summarizing it and generate a PowerPoint to share the results. The files remain available for download throughout the conversation.

Single conversions need only a line, such as "Convert this Word document to a presentation" or "Explain this Excel spreadsheet in a Word report with commentary." The feature works on all plans on the web, Claude Desktop and Claude Mobile, with a 30MB maximum per uploaded or downloaded file.